The PR code review example in the Claude Code Base Action README is a workflow named `Claude Code Review`. It triggers on `pull_request` events of types `opened` and `synchronize` and runs on `ubuntu-latest`. After checking out the code with `actions/checkout@v6` and `fetch-depth: 0`, it runs `anthropics/claude-code-base-action@beta` in a step with `id: code-review`, whose prompt asks for a markdown review of code quality, potential bugs and performance issues.

```yaml
on:
  pull_request:
    types: [opened, synchronize]

jobs:
  code-review:
    runs-on: ubuntu-latest
    steps:
      - name: Checkout code
        uses: actions/checkout@v6
        with:
          fetch-depth: 0
```